**Q: I'm new to sandboxing, so bear with me. When I run a program through Anthropic Sandbox Runtime, does it start out able to do most things, or do I have to grant permissions one by one?**

Anthropic Sandbox Runtime (`srt`) is designed with a secure-by-default philosophy, tailored to common developer use cases. Processes start with minimal access, and in the words of the project's README, "you explicitly poke only the holes you need." For writes and for the network, access is denied until you allow specific paths or domains. Reads are handled differently: they are allowed everywhere by default, and you deny the regions you want to protect.